**Worked Example: A Productivity Agent and Its Search Bill**

Consider a developer building an agent on Claude 3.7 Sonnet with the Anthropic API's web search tool, as launched on May 7, 2025. The agent fits the productivity use case that Anthropic listed: agents that incorporate the latest company reports, competitive intelligence, or industry research.

**One request.** A user asks for a summary of a company's latest report. The request would benefit from up-to-date information, so Claude 3.7 Sonnet reasons about whether a search would make its response more accurate. If it would, the model writes a targeted query, retrieves relevant results, analyzes them for key information, and answers with citations back to the material it found. The same sequence serves another listed use case, developer tools, where Claude references the latest API documentation, GitHub releases, and technology updates.

**The cost.** The launch price was $10 per 1,000 searches plus standard token costs. If the agent ran 3,000 searches, the search charge at that price would be 3 × $10 = $30, with token costs added separately. The price also applied to the two other launch models, the upgraded Claude 3.5 Sonnet and Claude 3.5 Haiku.

**A customer's view.** Dennis Xu, co-founder of Adaptive, an AI tool that lets consumers create end-to-end apps, commented on result quality in the launch announcement. He said Anthropic's web search delivered consistently thorough results that outperformed other tools Adaptive had tested, and he praised the depth and accuracy of Claude's responses and its ability to function as a research agent.